**Reading the repository lists of a Claude Tag Bundle**

A Bundle in the Claude Tag API can be attached to Slack channels and workspaces, and it grants Claude access to GitHub repositories through two lists. The `repositories` field is the write access list, and `read_only_repositories` is the read-only list. The API is in beta (header `experimental-claude-tag-2026-10-21`) and is open only to Claude Enterprise organizations.

One call to Get Bundle Repositories delivers both lists whole, because the response isn't paginated. Within each list, entries are ordered by Unicode code point with case ignored. A repository that has write access is shown once, in the write access list, and never in the read-only list beside it.

The names in the response are live. They reflect what GitHub calls each repository and organization at the moment of the request. Two reads a week apart can therefore differ even though nobody edited the Bundle: renaming a repository, or renaming the GitHub organization that owns it, changes the entry.

The response is also not a full inventory of what the Bundle can reach. Four kinds of access are left out:

| Omitted access | Why it matters |
| --- | --- |
| Repositories of a personal account | It can be write access |
| A GitHub Enterprise host on a port other than 443, or one set up twice | It can be write access |
| A GitHub organization that was disconnected | It can work and be listed again if the connection returns |
| A repository that the GitHub App stopped reaching | It can work and be listed again if the repository returns |

Two empty lists consequently don't prove that a Bundle grants nothing. Omitted access survives even when both lists are cleared through the API, and claude.ai is the place to change it.